**New here. My plan was to complete the whole self-hosted Claude Managed Agents install on Kubernetes and sort out `runc` afterwards. Is that the right order?**

For a first install, pause earlier. Follow the stack install until `cma-values.yaml`, the sandbox values file, is saved, and stop before the last `helm install`. Then label and taint the sandbox nodes, apply the `runc` RuntimeClass, and set `runtimeClass.name` to `runc` and `runtimeClass.create` to `false` in the values file. With those done, run this from the top directory of the archive for your server's release:

```bash
helm install cma kubernetes/chart --namespace cma -f cma-values.yaml --wait
```

Use `runc` only if the nodes can run neither gVisor nor Kata, because its sandboxes share the node's kernel. The cluster must be outside GKE.